**I always assumed Claude just gives you text to paste somewhere. My manager wants a budget sheet where the totals actually recalculate, plus slides. Is Cowork any use for that?**

Yes, both of those fit. Claude Cowork can deliver professional outputs, and these include spreadsheets with working formulas and formatted presentations, so you aren't limited to text that you paste elsewhere. Cowork is the part of the Claude Desktop app where you hand off complex, multi-step tasks without opening a terminal, and it can also access your local files directly without manual uploads. You need a paid plan to use it: Pro, Max, Ultra, Team or Enterprise. Cowork works in Claude Desktop on macOS, Windows and Linux, where the Linux app is in beta.